**Q: I turned off the big switch at the top of Claude Tag settings so that only our API-approved Slack channels would have Claude. Now Claude is off in those too. Why?**

That is the wrong switch for this setup. The one at the top of Claude Tag settings turns Claude off in approved channels as well. To limit Claude Tag to approved channels, an Owner turns off the switch at the top of the **General** tab on the **Slack** page (`https://claude.ai/admin-settings/claude-tag/channels/slack`). After that, reset each workspace and channel that has its own setting, and set up approved channels with `enabled` set to `true` through the Claude Tag API, which is in beta for Claude Enterprise plans. One-to-one DMs, guest channels, and shared channels need additional steps.